How large does the input get before the Claude Messages API begins summarizing, when a developer opted in but never chose a number? The answer is 150,000 input tokens. This figure is the built-in starting point for threshold compaction, the beta feature enabled with a `compact_20260112` edit. It applies only to requests that include the edit and leave the threshold unset; a request that configures its own threshold compacts at that value instead.